"Review" alone is too vague a summary for a Claude Code slash command, and "This command reviews PRs" wastes words on "This command". A better version is "Review PR for code quality and security": it opens with a verb, names what is checked, skips the words "command" and "slash command", and fits within 60 characters for clean display. Verbs such as Review, Deploy and Generate are the suggested openers. These judgments come from the plugin-dev plugin's frontmatter reference, in its advice on the `description` field.

```yaml
description: Review PR for code quality and security
```